Finding a member by email address, changing that member's role, or removing them from a Claude Enterprise (claude.ai) organization became possible through an API on July 14, 2026. The same release let callers list members, send invites and withdraw them, read custom roles, and manage groups along with who belongs to them. These operations shipped in beta, for every Claude Enterprise organization, as the Admin API's user management feature.